**Q: We're building a tool that adds exhibitors to a Zoom event, edits them when details change, and drops the ones who cancel. Which permission handles all that?**

Two Zoom classic OAuth scopes match that work: `zoom_events_exhibitors:write` and `zoom_events_exhibitors:write:admin`. The Zoom plugin in Anthropic's knowledge-work-plugins repository describes both, in its classic scopes reference, as "View and manage exhibitor information for an event". Each is associated with the same three Zoom Events APIs, and they line up with your three tasks. Create an exhibitor adds one, Update exhibitor for an event edits one, and Delete an exhibitor removes one. List exhibitors and Get an exhibitor appear under the exhibitor read scopes, `zoom_events_exhibitors:read` and `zoom_events_exhibitors:read:admin`.